Graduate student Julián wants to try a second approach to a simulation without disturbing the remote task already in progress, so he attempts to branch a copy of it from his terminal. Claude Code answers `--fork-session can't fork a cloud session, so nothing was opened or sent.`

The `--fork-session` flag in Claude Code doesn't work on cloud sessions, the sessions that run on cloud infrastructure. As the message says, his command neither opened a session nor delivered any text. If Julián wants to talk to the existing cloud session, he drops `--fork-session` and sends a message with `-p`:

```bash
claude -p "your message" --cloud <session-id>
```

That command messages the original session itself, not a copy of it.